# The Parts of the Carta Investors Plugin

Carta Investors is a plugin on the Claude marketplace. Its listing describes write-capable skills for querying and updating investor data, performance benchmarks, regulatory reporting, AGM (annual general meeting) deck generation, brand extraction and more. The plugin works through the Carta MCP (Model Context Protocol) server. Because the skills are write-capable, they are not limited to reading: updating investor data is part of their stated scope.

The plugin contains three kinds of components: skills, a slash command and a hook.

**Skills** each cover one job. An example is `carta-consolidating-financial-reports`, which builds consolidating financial reports across multiple entities in Excel. It offers three reports: a consolidating P&L (the profit and loss, or income, statement), a balance sheet and a trial balance. A user can ask for one of them or for all three.

**The slash command** is typed directly:

```
/portco-financials-and-kpis-review
```

Running it opens a financials extraction session for review and publishes that session. The listing calls it a deterministic entry into the review route of the `carta-portco-financials-and-kpis` skill. The command and the skill have similar names, but the command ends in `-review` and leads to that one route of the skill.

**The hook** is of the `PreToolUse` type. As its name suggests, it runs before a tool call.